**Uploaded and Repository-Synchronized Plugin Marketplaces Compared**

The `anthropic_beta_plugin_marketplace` data source in the Anthropic Terraform provider reports where a plugin marketplace's Plugins come from through its `source` attribute. That origin determines how three synchronization attributes behave.

A value of `manual` means the Plugins are uploaded. The values `github`, `gitlab` and `public_git` mean they are synchronized from the Git repository that the owner connected, and nothing can be uploaded into such a marketplace. A fifth value, `directory`, stands for Anthropic's own catalog, which this API does not list.

| Attribute | `manual` marketplace | Repository marketplace |
|---|---|---|
| `sync_status` | Always null | Null until a synchronization is first attempted, then the most recent outcome |
| `last_sync_ended_at` | Null | End time of the latest attempt to finish, or the creation time if no synchronization has run |
| `last_sync_read_sha` | Null | Null until an attempt first reads the repository, then the commit last read |

The outcomes that `sync_status` names are `success`, `in_progress`, `failed_content`, `failed_transient`, `failed_auth` and `failed_limits`.

Neither of the `last_sync_` attributes is evidence of success. `last_sync_ended_at` is an RFC 3339 time recorded for the most recent finished attempt whatever its outcome. `last_sync_read_sha` holds the commit read by the last attempt that reached the repository, whether or not the content was then accepted, and `sync_status` is the attribute to consult alongside it. An attempt that ends in `failed_auth` or `failed_transient` leaves `last_sync_read_sha` unchanged.